**Check, ask, swap**

Three developer actions keep a long agent conversation manageable on the Claude API. First, measure how big the conversation is whenever a response comes in. Second, request a summary from Claude as the conversation nears the context window, which is the space it must fit in. Third, remove the old messages and substitute the summary. This pattern is how server-side compaction works. It is a beta feature, so the requests involved need the beta header `compact-2026-09-04`.